A Claude API request that leaves effort unset runs at `medium` on Claude Haiku 5.5, Claude Sonnet 5.6, or Claude Opus 5.6, but at `high` on Claude Fable 5.2. Switching such a request from Claude Opus 5.6 to `claude-fable-5-2` therefore changes the level in use even though nothing else was edited. The cause is the per-model default of the effort parameter, the control for thinking depth, latency, and cost.